Skiers stop at a resort's touchscreen kiosk to ask which lifts suit beginners. The kiosk runs on Claude Opus 5 through the Claude API, and its answers fill several screens while a line forms. Hoping for shorter replies, the developer lowered the effort setting, but many answers stayed long.

Claude Opus 5's default user-facing responses can run long, which differs from the more concise style typical of Claude's latest models. Lowering effort does not reliably shorten them. The recommended fix is to prompt explicitly for conciseness.

For the kiosk, the developer could write an instruction like this one:

```text
Be concise. Guests read your answer on a small kiosk screen while others wait,
so reply in two or three sentences.
```

Stating the reason helps, because Claude can generalize from an explanation. The Claude Opus 5 prompting guide offers a sample instruction under "Response length and verbosity".